**Looking up a few members instead of everyone**

Hiro, on an engineering firm's help desk, is helping two colleagues who asked about their saved Claude instructions. His habit is to download the whole organization's list and search it by hand.

The Claude Compliance API's `GET /v1/compliance/organizations/{org_uuid}/user_preferences` endpoint (beta, Enterprise organizations only) can narrow the list for him. The `user_ids[]` query parameter restricts results to specific users, at most 10 per request. Omitting it lists every eligible member. Hiro finds the IDs through `GET /v1/compliance/organizations/{org_uuid}/users`, then repeats the parameter for each person:

```bash
curl -G https://api.anthropic.com/v1/compliance/organizations/$ORG_UUID/user_preferences \
    --data-urlencode "user_ids[]=$FIRST_USER_ID" \
    --data-urlencode "user_ids[]=$SECOND_USER_ID" \
    -H 'anthropic-version: 2026-10-21' \
    -H "Authorization: Bearer $ANTHROPIC_COMPLIANCE_API_KEY"
```

An entry that doesn't name a current member matches nothing, so the ID of someone who has left the organization produces no row.